Priya runs a small finance team, and she built an add-on for Claude that she now uses every month-end. Two analysts on her team want the same thing, and she wants to hand it to those two people only.

Plugin sharing covers this. Anthropic announced in the Claude changelog entry "You can now share plugins" that users on Claude Team and Enterprise plans can share a plugin with specific people in their organization. It works the same way as sharing skills in Claude.

One condition applies: the plugin must be one that the person sharing it uploaded or created. Priya created hers, so if her company is on a Team or Enterprise plan and its skill sharing setting is on, she can share the plugin with the two analysts.